**Q: Zoom plugin's Meeting SDK triage checklist: what are the steps?**

The partner-built Zoom plugin for Claude, in `anthropics/knowledge-work-plugins`, has a Meeting SDK triage intake with six steps:

1. Which SDK and which platform the developer is using.
2. On the web, whether it is Client View or Component View.
3. Whether they are joining as an attendee or starting as host, and with which role.
4. The exact input values and formats, copied and pasted with secrets redacted.
5. Which symptom bucket the problem falls into.
6. A minimal reproduction plus logs.

Together these steps turn a vague report that the Meeting SDK isn't working into something specific enough to answer.